**No changes needed for already-listed Claude extensions**

No changes are needed from a developer who already has something listed in the Claude directory, and that applies equally to a skill, a connector, or a plugin. Anthropic gave this assurance on September 25, 2026, when it introduced a new way to submit plugins and track their review. That new way is the directory submission portal.